Mateo coordinates outdoor events and codes on the side. He wants Claude to read him weather alerts, but the JSON he receives has names like `areaDesc`, while his Rust fields are written in snake_case.

The Rust weather server in the Model Context Protocol (MCP) tutorial, built on the `rmcp` SDK, handles this case. It takes its data from the National Weather Service API at `https://api.weather.gov` and deserializes responses into structs marked `#[derive(Debug, Deserialize)]`. A `#[serde(rename = ...)]` attribute maps each camelCase JSON field to its snake_case counterpart:

```rust
use serde::Deserialize;

const NWS_API_BASE: &str = "https://api.weather.gov";
const USER_AGENT: &str = "weather-app/1.0";

#[derive(Debug, Deserialize)]
struct AlertProperties {
    event: Option<String>,
    #[serde(rename = "areaDesc")]
    area_desc: Option<String>,
    severity: Option<String>,
    description: Option<String>,
    instruction: Option<String>,
}
```

The forecast struct does the same for `temperatureUnit`, `windSpeed`, `windDirection` and `detailedForecast`. The project lists `serde` 1.0 with the `derive` feature in `Cargo.toml`.